Once the server has archived the thread that made a custom tool call, Claude Managed Agents (beta) can refuse the tool's answer with a 400. That refusal should be logged without ending the event loop, while unrelated failures should still surface. Python achieves this with `except anthropic.BadRequestError as error`. TypeScript rethrows anything other than `Anthropic.BadRequestError`:

```typescript
try {
  await client.beta.sessions.events.send(session.id, {
    events: [{
      type: "user.custom_tool_result",
      custom_tool_use_id: event.id,
      content: [{ type: "text", text: result }],
    }],
  });
} catch (error) {
  if (!(error instanceof Anthropic.BadRequestError)) throw error;
  console.log(`Answer to ${event.name} refused: ${error.message}`);
}
```